An integration that reads the details of a user's AI call summary in Zoom Phone has three granular OAuth scopes to consider, according to the scopes reference bundled with the partner-built Zoom plugin for Claude:

```
phone:read:ai_call_summary
phone:read:ai_call_summary:admin
phone:read:ai_call_summary:master
```

That reference, which pairs Zoom API endpoints with their scopes, lists all three against the endpoint named Get User AI Call Summary Detail.